An engineering manager's data scientists already build everything on Amazon's cloud. He wants to add a language model but fears a separate platform would split his teams across two sets of tools.

Aura Intelligence avoided that split by accessing Claude through Amazon Bedrock, which connected with its existing AWS infrastructure. In Anthropic's case study, Aura technical leader Setareh Lotfi said: "We were already using AWS services, particularly SageMaker for our data science stack. Having Bedrock align with our existing tools reduced development complexity and enabled better collaboration between our data science and engineering teams." By her account, the workforce analytics company gained two things from the fit with tools it already ran: simpler development, and closer work between the two teams.